A medium-effort Claude configuration cleared the quality floor by a single point in the replay of a measured migration on a frontier-hard eval, after the same model tier had failed at low effort as the search's first probe. One point was within the eval's run-to-run noise, so the pass could not yet be accepted as the result to beat. Running the configuration again before naming it incumbent is what the model × effort cost walk's promotion rule, n >= 2 near the floor, demands.